An Anthropic-managed service account, with an ID of the form `svac_...`, can appear in the usage report of the legacy Usage and Cost API for Claude Console organizations. Usage from some Claude Managed Agents sessions is reported under it. The account is not listed alongside the service accounts that the organization creates itself, which is why its ID may look unfamiliar.